**I've barely touched Claude Code. Is Anthropic's Claude Code webinar series going to be over my head, or is it only for beginners?**

Neither. Anthropic's Claude Code webinar series, headlined "From manual coding to multi-agent orchestration," is meant for users at any stage. For newcomers, it covers getting started with Claude Code in an hour. For teams, it covers scaling up with agentic coding patterns. At the far end, it shows what an advanced Claude Code implementation could look like for an organization. Someone who has barely used the tool can begin with the getting-started material, and the same series continues into team and organization-level topics for people with more experience.